Before a Friday hack day, an insurance company's .NET engineer wants her laptop ready for an agent in which Claude starts slow jobs and picks up their results later. She plans to follow Anthropic's tutorial on building an async tool loop, which calls the Claude Messages API directly and takes about 15 minutes. Her checklist has three items. She installs the latest version of the SDK. She makes sure that the SDK can find a credential; on her own computer, signing in with the CLI provides one, and other kinds of credentials exist too. Because she is writing the C# program, she also needs .NET 9 or later, a requirement that applies to the C# version specifically. Separately, she picks a Claude model that supports async tools.